**Q: I'm writing my first doc comments for anthropic-sdk-rust and can't tell who I'm writing for. Rust experts? People who already know the Claude API?**

Write for two readers at once. The contributor rules in the CLAUDE.md of the Anthropic SDK for Rust name them: an SDK engineer who knows little Rust, and a Rust engineer who is new to this API. The rule covers docs, comments and messages alike.

For style, it asks for full sentences and the standard technical terms, and lists "returns, deserialize, symlink, localhost, cancel safe" as examples. The models that it points to are the docs of tokio or reqwest.